A data analyst at a subscription business has a question about her NetSuite data that no ready-made summary answers, and she would like to know whether the Claude connection offers anything for custom queries. She checks the NetSuite listing in the Claude marketplace, which describes using AI to query and analyze NetSuite data. Two of its 17 tools have SuiteQL in their names:

```
ns_runCustomSuiteQL
ns_getSuiteQLMetadata
```

The first name pairs "run" with custom SuiteQL, and the second pairs "get" with SuiteQL metadata. These sit in the list separately from `ns_runReport` and `ns_runSavedSearch`, which name reports and saved searches. The listing shows only the names of the two SuiteQL tools, with no query examples or inputs.